A developer experience team at a publishing company has been pasting install instructions for its internal extensions into chat. An administrator can publish them centrally with **Plugin marketplaces**, on the **Plugins** page under **Organization settings > Desktop 3P** in the Enterprise Admin Console. Developers who run `/plugin` in Claude Code in the terminal then see those marketplaces labeled `offered by your organization`. Not every marketplace appears. Claude Code skips some, such as ones that need a helper script or that set a level for each plugin, so the team should check for those traits when one is missing. The change also removes something: developers can't use the plugin directory (`/plugin directory`), and plugins installed from it don't load. Anyone who relies on a directory plugin should hear about this before the rollout.